**Deploying an MCP server with no dependencies or cloud setup**

A team that wants to deploy a Model Context Protocol (MCP) server for Claude Desktop can skip both provisioning cloud infrastructure and managing dependencies. The server runs on each user's machine, the Node.js runtime is built in, and installation through Claude Desktop takes a single click. This low-overhead way of deploying is what desktop extensions offer.